Everything that leaves the build pipeline at a satellite-imagery startup gets gzipped and stamped with a `pipeline_run` field. Now the pipeline is about to carry the team's answers about messages that Anthropic flagged.

Both habits would break those answers. In Enterprise Frontier Safeguards (beta) on Claude Platform, a team answers a Safety Case (Anthropic's request to investigate messages) with a response file in a strict format. Only six fields are permitted: `schema_version`, `case_id`, `submitted_at`, `determination`, `policy_categories`, and `verdicts`. Any extra, such as `pipeline_run`, makes the file invalid.

The file also has to be plain JSON, no larger than 256 kB, with no key appearing twice, and stored with the bucket's default encryption. The developer should skip compression and stamping for `review-responses/` and check these rules before uploading, since Anthropic doesn't report invalid files.